In the config file of a ski resort's lift staffing tool, one value named `TOKEN_LIMIT` feeds two request fields. The developer is turning on reasoning for Claude Haiku 4.5 (`claude-haiku-4-5-20251001`) and assumes that the allowance for thinking and the overall limit can both be 10,000.

They need separate values. Claude Haiku 4.5 uses manual extended thinking, the legacy mechanism where `budget_tokens` sets a target for the tokens Claude spends thinking. On the Claude API, `budget_tokens` must be less than `max_tokens`, which leaves room for the response itself. These Messages API fields meet the rule:

```json
"max_tokens": 16000,
"thinking": {"type": "enabled", "budget_tokens": 10000}
```

The one exception is a request that uses interleaved thinking, where the less-than rule doesn't apply. Should the tool move to a Claude 4.7 or later model, `type: enabled` with `budget_tokens` returns a 400 error.